Resumable Messages and client-side fallback can't be used together. Client-side fallback is the beta middleware in the Claude SDKs that takes a refused Messages API request and tries it on the next model you listed. The incompatibility covers two setups: having `resumption` turned on, and using the automatic resume that the SDK helpers offer. The middleware can't be combined with either one.